Rosa runs a small online candle shop and already uses Claude to draft emails. She would like to ask questions about her company's money in the same place, and get current figures instead of waiting for a month-end spreadsheet. While browsing the Claude marketplace she finds Finaloop, a plugin whose page sits at claude.com/marketplace/plugins/plus-margins. The address ends in "plus-margins", but the product named on the page is Finaloop.

The listing introduces the plugin as "Your business financial brain" and says that users can talk to every number in their business in real time. That description is the listing's own claim, and it matches what Rosa wants: a conversation about her figures. To try it, she would use the "Add to Claude" link on the Finaloop page, which opens in a new tab.